**`KillMode=mixed` for the self-hosted orchestrator**

`KillMode=mixed` makes systemd send `SIGTERM` to a unit's main process alone. It suits the Claude Code self-hosted runner orchestrator when the `spawn-runner` hook submits its workload to a platform and exits: run the orchestrator as the unit's main process and set this mode. It is harmful when the hook starts runners as processes in the orchestrator's own unit. Those runners get no `SIGTERM`, systemd later sends them `SIGKILL`, and they exit without draining their sessions or running their `post-session` hook. Self-hosted environments are in public beta on Team and Enterprise plans.